# Scenario: forwarding every call to a remote browser

Suppose your browser lives behind a remote service, and you are writing a driver for the beta browser toolset (`browser_toolset_20260801`) in the Anthropic TypeScript SDK. Writing one method per member is not required. In your subclass of `BetaAbstractBrowserToolset20260801`, override `execute(ctx, name, input)` and skip the `super` call, and every call can be forwarded. Calling `super.execute(...)` is the other use of the hook, for running code around each call.

The override has a side effect on what is advertised. Once `execute` is overridden, every member counts as served, and the model is offered all members that are on by default. If the remote service lacks some of them, switch those off in `configs`:

```ts
const browser = new RemoteBrowser(remote, {
  configs: { hover: { enabled: false }, left_click_drag: { enabled: false } },
  toolConfigs: { cache_control: { type: 'ephemeral' } },
});
```

`RemoteBrowser` and `remote` are your own class and client. The `toolConfigs` option adds other fields to the toolset's `tools[]` entry, here `cache_control`. If it is omitted, no such fields are sent.

Ordering matters when the forwarding code translates inputs. `execute` runs after the policies and the `confirm` approval callback, so no check applies to an input that you alter there.

The example passes no `filePolicy`, so uploads are refused and download paths remain hidden. To support uploads, supply a `BetaFilePolicy` such as `BetaNodeFilePolicy`, which refuses a call by throwing, and enable `file_upload` in `configs` along with a `confirm`.

When the remote service later gains `hover`, the way to change the option is to construct a new toolset with updated `configs` and start a new runner with it.